Where code runs affects how it should authenticate to the Claude API. For local development, signing in with the `ant` CLI is recommended. Code running in CI or on a server with an identity provider should use Workload Identity Federation instead. API keys and App Attest are two more methods. A developer deciding among these four will find them compared in Claude Platform's Authentication guide.